# Incident review (fictional): two sources of dropped Claude Haiku 5.5 reasoning, no failed requests

**Setup.** A trip-planning service calls the Messages API for several customers and keeps all chats in one store. Workers hold credentials for two unlinked accounts, A and B. A fallback sends traffic to Claude Haiku 4.5 when the team chooses to. Stored assistant turns include thinking blocks, the content blocks of type `thinking` that carry the model's reasoning.

**What happened.** Dashboards showed no errors, yet some resumed chats ran without their earlier reasoning.

**Cause 1: the worker pool ignored accounts.** A chat begun under account A was sometimes resumed under account B. A thinking block from Claude Haiku 5.5 is usable only by the account that produced it or by an account linked to that one. The API removed A's blocks from B's requests before Claude Haiku 5.5 received them, then completed those requests successfully.

**Cause 2: the fallback.** Claude Haiku 4.5 can't read Claude Haiku 5.5's thinking blocks. In requests addressed to Claude Haiku 4.5, the API discarded them and returned no error.

**What was not a cause.** Chats that began on Claude Haiku 4.5 and later moved to Claude Haiku 5.5 kept their reasoning, as that direction of switch does.

**Actions.**

1. Record the producing account with each chat, and replay the chat through that account.
2. Reject the proposal to trim history at a model switch. A router or fallback should keep sending the whole conversation.
3. Log every fallback to Claude Haiku 4.5, since no error marks the dropped blocks.